# Briefing for a finance analyst: reading Linked billing numbers

Our product uses Linked billing, a beta feature of Claude Platform OAuth, so some Claude API requests are charged to customers' Claude organizations and others to us. This briefing explains how the split appears.

**What customers pay for.** We tell each customer, before they link, that we bill them only for Claude usage caused by them and their users in our product.

**What we pay for.** When we absorb a customer's request, engineering still tags it with the customer's user profile ID through the `anthropic-user-profile-id` header, so it counts in that profile's usage. Only the `billing_policy` field differs: it's either left out or set to `"self"`. Our Python service uses the explicit form:

```python
import anthropic

client = anthropic.Anthropic()

message = client.beta.messages.create(
    model="claude-opus-5-6",
    max_tokens=1024,
    messages=[{"role": "user", "content": "Hello, Claude"}],
    betas=["user-profiles-billing-2026-10-01"],
    user_profile_id="uprof_01HV9Z",
    billing_policy={"type": "billing_policy", "bill_to": "self"},
)
```

This option isn't open to every organization. One that Anthropic has limited to billing customers has these requests refused with `linked_billing_required`.

**Where to look.** The User profiles page in the Claude Console (https://platform.claude.com/customers/user-profiles) has **Requests**, **Tokens** and **Your spend** for our profiles. A request that the customer paid for raises the first two and is left out of **Your spend**. Volume on a profile therefore doesn't show by itself that we were charged.

**Timing.** The page updates about once an hour, and an individual request can take a few hours to appear. A figure pulled minutes after a batch of traffic may be incomplete.